**From federation HTTP paths to TypeScript SDK resources**

Two groups of HTTP endpoints cover federation for an organization: those under `/v1/organizations/federation_issuers` and those under `/v1/organizations/federation_rules`. The paths are flat, but the Anthropic TypeScript SDK nests both groups beneath one shared beta parent. Issuer endpoints are reached through its `issuers` property and rule endpoints through its `rules` property. That parent, on an SDK client named `client`, is `client.beta.organization.federation`.

```ts
client.beta.organization.federation.issuers // /v1/organizations/federation_issuers
client.beta.organization.federation.rules   // /v1/organizations/federation_rules
```